**My footage is shaky and the fast movements are smeared. Will QuickDesign's Topaz upscale smooth that out?**

It won't, according to the QuickDesign skill. The skill describes `topaz-video-upscale`, QuickDesign's Topaz model, as purely a resolution upscale, and it lists motion blur and shake as problems that the model does not help with. Any motion artifacts already present in your video stay in the output. You get a higher-resolution file, such as 1080p or 4K, that still shows the same blur and the same shake.